Why does one coding task show up while a nearly identical one does not? A developer at a weather-data company builds a release-notes helper that reads transcripts of Claude Code work. Two tasks ran in the cloud on the same day, yet the helper finds only one.

Both were Claude Code cloud sessions, which run on cloud infrastructure instead of the user's machine. The Compliance API on Claude Platform generally does not include them. The exception is narrow: the remote session endpoints, which serve sessions in the cloud, return a Claude Code cloud session only when it belongs to a project in the new projects experience.

The first thing to check is whether the missing session belongs to such a project. If it does not, the Compliance API will not return it. If it does, check for deletion, since deleted remote sessions are not listed.